Claude Tag's Salesforce connector authenticates through the OAuth 2.0 client credentials flow. Under this arrangement Claude holds a credential of its own and does not connect as any individual person. The credential comes from an app created in Salesforce with that flow enabled, and the app's Consumer Key and Consumer Secret serve as the client ID and client secret that the connector uses.